**`api_key_requester_unconfirmed` (HTTP 403)**

`api_key_requester_unconfirmed` is a Claude API error code returned with HTTP status 403 in `error.details.error_code`. It means the API could not confirm that the request came from the caller's organization, so it refused a change to an API key. Sending the same request again is safe. If the error continues, contact Anthropic support and give them the `request_id` from the response.